**When a cash figure or four-year trend cannot be produced**

A request for cash on hand or a four-year comparison cannot be met from MYOB, and Claude should say so openly. The ledger gives the receivables and payables legs but never cash, and receivables must not stand in for it. History reaches only the current and prior two financial years, and a shorter series must not be passed off as complete. Customer records hold names and balances without contact details. The report-builder skill of Anthropic's Small Business plugin lists these three limits so they are stated in the report rather than discovered mid-run.